The same prompt that graded coffee-roast logs perfectly yesterday ended today with `program_error` and no explanation. Before rewriting the prompt, the roastery's developer should look one level down.

The grading is a workflow run in Claude Managed Agents (dynamic workflows, beta, header `managed-agents-2026-04-01`): the agent writes a program, and its agents work in session threads. A thread fails when a `session.error` of type `model_rate_limited_error` or `model_overloaded_error` reaches `retry_status.type` of `exhausted`. If the workflow lets that failure end the run, the run finishes with `program_error`, which doesn't say what caused it.

The cause is in the failed threads' events. List the session's threads, find those with the run's `workflow_run_id`, and read the events of the ones that failed. A broken workflow rule found after the start can also produce `program_error`, so the code alone settles nothing.